**Scenario Questions With Model Answers: Operating `ant`**

Each scenario concerns `ant`, the Claude API's CLI.

**1. A job pipes a bearer token into `ant` and appends a JSON request body to the same pipe. What should change?**

The body must move to flags. `--auth-token-stdin` reads standard input to its end, leaving none of it for a request document. `--api-key-stdin`, which supplies an API key, carries the same restriction.

**2. An engineer has an API key scoped to the organization and wants requests to carry a workspace. What are the options?**

Pass a `wrkspc_...` ID to the global `--workspace-id` flag, or set `ANTHROPIC_WORKSPACE_ID`. Both fill the `anthropic-workspace-id` header. Admin API commands define their own `--workspace-id`, which names the workspace they manage.

**3. The same engineer now targets Claude Models on Google Cloud (Anthropic managed). Do `--workspace-id` and `--base-url` still apply?**

The `--google-cloud-*` flags take their place: `--google-cloud-project`, `--google-cloud-workspace-id`, `--google-cloud-location` and `--google-cloud-base-url`. `--base-url` is the general override for the API base URL.

**4. This command exits with code 1 and leaves stdout empty. Is it safe to rerun immediately?**

```bash
ant beta:agents create \
  --name "Research Agent" \
  --model '{id: claude-opus-5-6}' \
  --transform idd
```

No. The GJSON path `idd` is a typo for `id` and matches nothing in the response body. The CLI sent the request before applying the path, so the agent (a beta resource) was created. The error and the body are on stderr, and the body should be read there before anything is sent again.